The `connect` subcommand of `ant beta:sessions` links a terminal to a session in Claude Managed Agents. It first shipped in version 1.32.0 of the `ant` CLI on September 10, 2026, and the full command is `ant beta:sessions connect`. Once attached, a developer can do three things from the shell: follow the session live, send messages into it, and allow or deny any tool calls that are waiting for approval.